**Old version and new version in a restore event**

Restoring a Claude Security knowledge document involves two versions: the earlier one that supplied the text, and the new one that the restore created. The Claude Compliance API activity `claude_security_knowledge_document_version_restored`, returned by `GET /v1/compliance/activities`, keeps them in separate fields. The earlier version is in `restored_from_memory_version_id`. The newly produced version, which links the event to the document's version history, is in the optional `memory_version_id`, a field that is missing on the rare events with no version identifier available.